Anthropic's clinical-trial-protocol skill (anthropics/life-sciences repository) describes what follows an early termination. Enrolled participants continue safety follow-up per protocol or on an abbreviated schedule, adverse events (AEs) are followed to resolution or stabilization, and participants are encouraged to complete a final safety visit. Data up to the termination point are collected and the database is locked. The final report goes to FDA and the institutional review board (IRB), and results are posted on ClinicalTrials.gov per 42 CFR Part 11 if applicable.